"Just add the Amazon option," a team lead tells the newest hire on a warehouse pick-list assistant written in Python. The hire finds two install lines that both look like Amazon and assumes one is an alias for the other.

They are different things. The Anthropic Python SDK treats Amazon Bedrock and Claude Platform on AWS as separate integrations, and each has its own pip extra, an optional install named in square brackets:

```bash
# Amazon Bedrock
pip install "anthropic[bedrock]"

# Claude Platform on AWS
pip install "anthropic[aws]"
```

So the hire needs one more detail from the lead: which of the two services does the warehouse use to reach Claude? If the answer is Amazon Bedrock, the extra is `bedrock`. If it is Claude Platform on AWS, the extra is `aws`.